**Claude emitted tool calls and then the turn ended in a refusal. No token. Do I still execute those calls before sending my next message?**

Don't run them. After a refusal, answer the calls with error results instead.

The general rule, for the Resumable Messages beta on the Claude API (header `resumption-2026-10-08`), applies when you continue an unfinished turn without a resumption token by adding a `user` message. Each `tool_use` block in the turn needs a matching `tool_result`, and those results go at the start of that `user` message, ahead of your text. Skipped calls are the exception and need no `tool_result`. A refusal changes what the results contain: they report errors, and the tools stay unexecuted.